**Creating a /controls-package skill**

`/controls-package` is an example name for a custom skill made from a controls-documentation task in Claude Cowork. First tell Claude your own rules for the task, such as the columns of your risk and control matrix (RCM) and your control-ID scheme. Then ask:

```
Make what we've done in this task so far into a skill called /controls-package.
```

Review the skill that Claude produces, and save it if Claude hasn't already. From then on it runs with your standards.